Moving a linked cloud account from one place to another goes through your account team or Anthropic support. The need arises because the Verification Portal for Claude Platform permits only one link per account at any time. If one of your other organizations might already hold it, check there. Repeated attempts achieve nothing while the portal is answering “This account is already linked somewhere else”.